If company sign-in to an LLM gateway is configured for Claude Code but has no effect, two exceptions are worth checking. Selecting a cloud provider with a variable like `CLAUDE_CODE_USE_BEDROCK` makes Claude Code disregard the setting. Claude Desktop never uses the Claude Code copy, since it looks in its own configuration for an identically named key. The name in both products is `inferenceIdpOidc`, and the Claude Code version of it is a managed setting that needs v2.1.347 or later.